Hoping to avoid a migration, the lead developer of a menu-translation app for restaurant groups lists the workspaces she already has and asks which can be upgraded in place. One is the Default Workspace, one is on Legacy zero data retention (Legacy ZDR), one is linked to a single restaurant group, and one is an ordinary shared workspace.

Claude Platform treats each differently when a company offers Enterprise Frontier Safeguards (EFS) to customers. EFS can't be turned on for the Legacy ZDR workspace, so she has to create a new workspace instead. The Default Workspace is excluded from the steps for turning on EFS. The workspace linked to one customer follows the rules for linked workspaces.

That leaves the ordinary workspace, where the standard steps apply: check what changes, get user profiles approved if it carries traffic, and turn on EFS.